Halfway through a long wedding-planning chat, a couple asks for a seating chart that satisfies thirty family constraints. The app's workaround is to open a fresh conversation with higher-quality settings and paste the history in.

Per-message effort in the Claude API addresses this case. Effort is the setting whose levels trade cost against quality, and the per-message form is requested with a system message plus a beta header.

Several rules decide whether it works as intended. The system message must go in a particular place. There are rules for when a change takes effect and for how long it holds, which tells the developer what happens to later small talk. The feature has its own errors and restrictions, and a list of the platforms and models that support it. The request shape and each of these rules appear at `https://platform.claude.com/docs/en/build-with-claude/effort-per-message.md`, which should be checked for the app's model and platform first.